Comparing forecast against actual, tracking variance, and reviewing both project-specific budgets and operating budget by category form the Budget side of a capacity plan. Managing deadlines, analyzing the critical path, planning buffers and contingencies, and mapping project timelines and dependencies form the Time side. Both groupings come from the `/capacity-plan` skill in the Operations plugin of Anthropic's knowledge-work-plugins repository, which also plans along a People dimension.